**Fixing invalid thinking blocks when your requests run without thinking**

An integration that has thinking off on the Claude API, through type `"disabled"` or `"between_tools"`, may still face the "bound to a different conversation" 400 error about a thinking block in its history. Deleting the invalid blocks manually is the remedy, just as it is when there's no way to send the binding setting. The automatic route has a side effect here: thinking would start, and output tokens would rise. That happens because the beta option for dropping blocks, `prefix_mismatch_behavior: "drop_block"`, needs thinking type `"adaptive"`.